**How to Send Files from a Claude Chat with WeTransfer**

The WeTransfer connector, offered as a plugin in the Claude marketplace, uploads files from a conversation to WeTransfer. Suppose a user has a document and two images in a chat and wants to get them to other people.

1. **Connect the account.** The user signs in with a WeTransfer account. According to the marketplace listing, the sign-in is secure, the assistant never sees the WeTransfer password, and the only permission it receives is to send files on the user's behalf.

2. **Ask for the files to be shared.** A request in the chat is enough. The document and images qualify, as would an export or a generated asset. One file can be shared alone, or all three can go at once.

3. **Collect the link.** The connector uploads the files to WeTransfer and returns a shareable download link, with no need to leave the conversation.

4. **Alternatively, have WeTransfer send an email.** If the user prefers direct delivery, the user adds one recipient or several. A title and a message may be added but are not required. WeTransfer then emails the transfer from the user's own account.

5. **Disconnect when access is no longer wanted.** The listing says this can be done at any time, and it revokes the access granted in step 1.